A help-desk console needs a per-employee view of Claude Enterprise usage: pick a person, then see their activity, chats and sessions. The developer's prototype downloads everything and searches for the email address.

The Compliance API can narrow most of these queries by user ID. List organization users (`GET /v1/compliance/organizations/{org_uuid}/users`) returns an `id` such as `user_01WxYzAbCdEfGhJkMnPqRsTu` beside each email. That identifier is accepted in three filters:

- `actor_ids[]` on the Activity Feed
- `user_ids[]` on retrieval of chats and messages
- `user_ids[]` on the remote session list

The local session list works differently, since it has no user filter. The console attributes those sessions by reading `user.id` on each session object and comparing it with the selected person's ID. Listing users requires a Compliance Access Key with the `read:compliance_user_data` scope.